**`415 Unsupported Media Type` when Claude exchanges or refreshes a token**

A `415 Unsupported Media Type` response from a Claude connector's `/token` endpoint points to body parsing, since some web frameworks handle JSON alone unless configured otherwise. Claude doesn't send JSON there. Its first token exchange and its refresh requests are form-encoded, following RFC 6749 section 4.1.3. The remedy is to add a form-urlencoded body parser so that the endpoint accepts `Content-Type: application/x-www-form-urlencoded`.